**Q: I always figured the system prompt was just another field I could regenerate on every request. Our backend reloads it from config each turn. Any risk with Claude Opus 5.6?**

Yes, if the config changes while conversations are in flight. On Claude Opus 5.6, editing the system prompt partway through a conversation can fail the prefix check, and the Claude API then returns a 400 error.

Restrict system prompt changes to new conversations. For your backend, that means fixing the prompt when a conversation starts and sending that same version on later turns, rather than whatever the config currently holds. When a conversation that has already begun needs different instructions, leave its system prompt untouched and add the instructions in a new message.